Running a six-person advisory boutique, Marta wonders how many live sale processes one banker can carry while still finding time to meet new owners, and she wants a real comparison point from a firm that leans on AI.

Anthropic's OffDeal case study gives one. OffDeal is an AI-native investment bank that helps founder-led businesses sell their companies. According to the case study, each OffDeal banker manages five to eight concurrent deals and meets two to three new potential clients per day. The bankers are supported by Archie, OffDeal's general-purpose agent built on the Claude Agent SDK, which rapidly prepares materials and generates analysis. Archie is connected to more than 20 data sources and handles work across every phase of a deal.